**Q: Our coding assistant runs sessions of forty-odd exchanges through the Claude API. A colleague insists that only the system prompt can be cached and the history gets no reuse. True?**

Your colleague is mistaken: conversation history can be cached too. On each request, place a breakpoint (a `cache_control` marker) on the last content block of the turn you appended most recently:

```
messages[-1].content[-1].cache_control = {"type": "ephemeral"}
```

The request after that one reuses the entire prior conversation as its cached prefix. Breakpoints from earlier turns stay valid as read points, which is why hits accrue step by step as the session lengthens. One condition applies throughout. Prompt caching matches the exact bytes of the prefix, so a change to an earlier part of the prompt invalidates every breakpoint at or after that change.